**Going back to the session list**

Once you're done looking at a Claude Code background session and want the overview of all sessions again, clear the prompt and press the left arrow, `←`, or run `/exit`. Either one lands you in agent view (`claude agents`, currently a research preview). This holds even if you never passed through agent view and came in by running `claude attach <id>` in a shell. Leaving this way is called detaching, and the session keeps running.